An administrator pulls her organization's Claude activity from the Compliance API. She knows that two teammates spent the afternoon revising a project charter together in Claude Docs and discussing it in comments, yet she finds none of those revisions or remarks in the data and suspects her script is broken.

The gap comes from a current limitation of Claude Docs. Activity inside a doc, such as edits and comments, isn't recorded in the Compliance API yet, so no change to her script will surface it.

To see who changed the charter, she has to look to the doc itself, provided it is shared with her. Claude Docs attributes every change to whoever made it, whether that is a person or Claude. The Artifacts admin guide for Team and Enterprise plans covers the Compliance API in more detail.